# LSP plugins and usage tracking in Claude Code

An LSP plugin is a Claude Code plugin that supplies a language server. Claude Code counts that server as used whenever it delivers diagnostics or answers a code navigation request. Because of this rule, an LSP plugin whose server is active in the user's sessions stays out of the **Not used recently** group on the **Installed** tab of `/plugin`, where idle marketplace plugins are collected.